A TypeScript parking app reserves spaces through its own function whenever it spots a tool call in Claude's reply, then adds the reply back to the conversation. One day a reservation goes through from a reply that had failed.

The app works alongside the Claude SDK tool runner (beta), and two guards apply. First, before running a call in your own code, confirm that the stop reason is `tool_use`:

```typescript
for await (const message of runner) {
  if (message.stop_reason !== "tool_use") continue;
  // Run the reservation call here.
}
```

Second, watch for `schema_enforcement_failed`, which models later than Claude 5.5 can report in the rare case that a response doesn't match your schema. In TypeScript and PHP, adding that turn as the last message with `pushMessages()` or `setMessagesParams()` makes the runner execute its tool calls, so leave the turn out.